**Questions and Answers on the Playwright Plugin in the Claude Marketplace**

*Who makes it, and how widely has it been installed?*
Microsoft makes the Playwright plugin, a browser automation and end-to-end testing MCP server, meaning a server that gives Claude a set of tools. The install count on its Claude marketplace listing stood at 319,887.

*Does Claude need to look at screenshots to operate a page?*
No. Playwright MCP drives the browser from structured accessibility data, and Claude works directly with the accessibility tree of the page. According to the listing, vision models are therefore not required, the automation is fast and lightweight, and the interactions are deterministic and reliable.

*What does it offer for testing in particular?*
Four further features come with the server. It manages tabs, inspects network requests, retrieves console messages and supplies test assertion tools for end-to-end testing workflows. The listing describes the assertion tools as comprehensive.

*How is a task started?*
A user asks Claude in ordinary language, and Claude then applies the browser automation tools that fit the request. One example prompt from the listing is "Run an end-to-end test that verifies the checkout flow works correctly". Smaller tasks are phrased the same way, such as "Click the Submit button and wait for the confirmation message" or "Navigate to example.com and take a screenshot".

*Where is the plugin listed?*
Its page is claude.com/marketplace/plugins/playwright.